**On Microsoft Foundry, must a `tool_addition` always point at a name in `tools[]`?**

Not under the `inline-tools-2026-09-15` beta header. It covers mid-conversation tool changes on the Claude API, Claude Platform on AWS, Claude Models on Google Cloud (Anthropic managed) and Microsoft Foundry, and there a `tool_addition` can carry a full definition in place of a `tool_reference`. In Python:

```python
{"role": "system", "content": [
    {"type": "tool_addition", "tool": {"type": "tool_definition", "definition": {
        "name": "search_database", "description": "Search the product database",
        "input_schema": {"type": "object", "properties": {"query": {"type": "string"}}}}}},
]}
```

During the beta, the computer use and browser use tools can't be defined this way; declare them in `tools` and add them by reference. Bedrock Mantle and Vertex offer only `mid-conversation-tool-changes-2026-07-01`, which is by reference. A supported model such as Claude Opus 5.6 is required; Claude Sonnet 5 isn't one.